Every five minutes, a warehouse-robotics team's chat channel repeats the same notice that a colleague accepted the risk on a security setting. Their job reads Security posture activities from Anthropic's Compliance API Activity Feed, looking back 4 hours on each run to catch late arrivals, so one activity comes back run after run.

The overlap is intended, and deduplicating on `id` is required because of it:

```text
for activity in page.data:
  if activity.id is not in stored_ids:
    store(activity)
    add activity.id to stored_ids
```

To confirm the fix, have someone attest to a control (record a statement about a recommended setting or practice) and run the loop until it stores the new `org_security_control_attestation_updated` activity. Then run it once more. A working loop does not store that activity a second time. A duplicate means that the `id` check, or the retention of `stored_ids` between runs, needs repair.